**Which constructor option takes a Bedrock bearer token in Python and TypeScript?**

*We have services in both languages calling Claude on Amazon Bedrock's `bedrock-runtime` endpoint. I tried to work out whether the token belongs in the session token field. Does it?*

It goes in the API key option instead. The session token field is for temporary AWS credentials, whereas a bearer token replaces AWS credentials. In Python, import the client from `anthropic` and use `api_key`:

```python
from anthropic import AnthropicBedrock

client = AnthropicBedrock(api_key="your-bearer-token", aws_region="us-west-2")
```

TypeScript gets its client from the `@anthropic-ai/bedrock-sdk` package and spells the options in camel case:

```typescript
import AnthropicBedrock from "@anthropic-ai/bedrock-sdk";

const client = new AnthropicBedrock({
  apiKey: "your-bearer-token",
  awsRegion: "us-west-2"
});
```

From there, both clients send requests with `client.messages.create`, using a Bedrock model ID such as `us.anthropic.claude-opus-4-6-v1`. For models numbered 4.6 or lower, install `"anthropic[bedrock]<2"` or `@anthropic-ai/bedrock-sdk@0`.